**Are plugin skills like /start fixed? I thought I had to take the Productivity plugin's briefing format as is.**

They're meant to be changed. In Claude Cowork, a plugin skill such as `/start`, the Productivity plugin's morning briefing skill, is a starting point. You can customize it with your own practices and expertise, or save what you've done in a task as a skill of your own. Either route goes through conversation with Claude, for example:

```
Make what we've done in this task so far into a skill, or edit the /start skill with my feedback.
```

After a few minutes of that conversation, the skill runs with your standards from then on.